Input token counts on a cached Claude conversation can include content that the developer never marked and could not have marked. When earlier assistant turns are cached, the thinking inside them can be stored together with the surrounding content, and reading it back counts as input tokens. This indirect route is how thinking blocks get into the prompt cache, since `cache_control` can't cache a thinking block directly.